**Why counting result lines mislabels Claude batch output**

Treating the first result line as the answer to the first prompt is a bug in code that uses Claude's Message Batches API. Results can come back in any order, so a summary of Macbeth could end up filed under Hamlet. The dependable link is the ID that the caller set on each request, named `custom_id`. The Anthropic Rust SDK sets it on the entry and exposes it again as `line.custom_id` on each result.

```rust
// when building the entry
BatchCreateRequest::builder().custom_id("request-1").params(params).build();
// when reading a result line
let id = line.custom_id;
```